**What a newly spawned agent knows about your work**

After a long discussion with the Claude Code session that coordinates a team, a new team member arrives with none of that conversation. What it does start with is the project's CLAUDE.md, MCP servers, and skills, loaded just as a regular session would load them, plus the spawn prompt that the coordinating session wrote. All of this sits in a separate context window. The coordinating session is called the lead and the new member a teammate, the two roles in Claude Code's experimental agent teams.